**Why an MCP server can't stall Claude for time**

A remote Model Context Protocol (MCP) server waiting for someone to finish work on a linked page might try to buy time by telling Claude that input is needed while asking for nothing. Claude doesn't pause in response. It calls the tool again immediately, spending a round (one result asking for input plus the call that answers it) each time. A tool error with `isError: true` that says what is missing is the better reply. The pattern to avoid on specification version 2026-07-28 is an `input_required` result lacking both `inputRequests` and upload targets.